To speed up a backfill of usage history, a developer fires ten requests in parallel. Several fail with status 429, so she creates a second key, hoping to double her allowance. The failures continue.

Limits on the Claude for Government Analytics API (beta) apply to the organization, not the key. An organization can send about 60 requests per minute across all its keys, and four at the same time. A request over either limit returns a 429 error, so a teammate's script using another key draws on the same allowance.

She caps the job at four simultaneous requests or fewer and paces it below 60 per minute. On a 429 or 503 with `rate_limited`, `too_many_in_flight`, or `reports_unavailable`, the job waits the number of seconds in the `Retry-After` header and tries again.